Five Zoom Contact Center endpoints manage user templates, and they need four OAuth permissions because getting one template and listing templates share a scope. The granular scopes reference in the Zoom plugin for Claude (anthropics/knowledge-work-plugins) gives that shared scope as `contact_center:read:user_templates:admin`. Creating, updating and deleting a template require, in that order, `contact_center:write:user_templates:admin`, `contact_center:update:user_templates:admin` and `contact_center:delete:user_templates:admin`.